A knitting-pattern assistant has learned that the server won't hold one crafter's conversation. For the fallback, the developer re-used the short follow-up request minus one field, which sends just the newest question with none of the earlier stitch counts.

Without a message thread (the Messages API beta `message-threads-2026-08-12` that stores a conversation server-side), the request has to carry the whole conversation. The Python fallback call is:

```python
reply = client.beta.messages.create(
    model="claude-opus-5-6", max_tokens=16000, cache_control={"type": "ephemeral"},
    system=SYSTEM,
    messages=history + new_messages,
)
```

It has no `thread` and no `betas`. The system prompt returns, and `messages` joins `history`, the app's own copy of earlier turns, to the new messages. This form uploads the whole conversation on every turn. Use it after `thread_unsupported_request`, or after `thread_not_found` on a continue request that directly follows a replay.